Jonas works on a design studio's internal tools. He wants a Zoom chat bot that pulls results from an outside service and remembers what each designer prefers, and he is looking for an example that does both.

The Zoom plugin for Claude has a sample selection guide in its Team Chat samples reference, and it recommends Zoom's unsplash-chatbot to developers who need to integrate external APIs, want database patterns or need user preference storage. The sample is an image search bot that calls the Unsplash API and persists data in SQLite or PostgreSQL. Its schema includes a place for preferences:

```sql
CREATE TABLE users (
  id INTEGER PRIMARY KEY,
  zoom_user_id TEXT UNIQUE,
  preferences TEXT
);
```

The reference rates it Intermediate. Jonas can study it at https://github.com/zoom/unsplash-chatbot.